Whenever the agent at a farm co-op needs a decision about a seed order, the TypeScript worker logs "finished" and exits. The cause is one line that leaves the event loop at any sign that the session has gone quiet.

In Claude Managed Agents, a `session.status_idle` event carries a `stop_reason`. When `stop_reason.type` is `requires_action`, the session is waiting on the client, and the loop has to keep streaming. Treating every idle event as the end is a bug. Only the other stop reasons end the turn:

```typescript
const stream = await client.beta.sessions.events.stream(session.id);

loop: for await (const event of stream) {
  switch (event.type) {
    case "session.status_idle":
      if (event.stop_reason.type !== "requires_action") break loop;
      break; // waiting on the client, keep streaming
    case "session.status_terminated":
      break loop;
  }
}
```

The worker also supplies what the session awaits, such as a `user.tool_confirmation` event for a paused tool call.